Requests from a Claude-made home screen widget in Claude for Android outlast the widget. Whatever it already sent to Claude is kept according to Anthropic's data retention practices, even after you delete the widget. This includes safety checks, in which Claude checks what a widget sends out. The widget feature is in beta on the Pro, Max, and Ultra plans.